Shadow mode in Inference hooks for Claude Enterprise, the state in which an AI security server returns verdicts but a deny blocks nothing, interacts with two switches. With **Validate tool calls** on, the server also receives tool call frames, the messages carrying tool calls for a verdict, and no tool call is blocked. With **Check files** on (file checks are in beta), a few files are still refused, for example if Anthropic can't read the organization's settings.